A head of engineering at a logistics company has watched her developers write code faster with an AI assistant for several months. Releases still arrive at the old pace, though, and she suspects that faster typing was only a small part of what slowed her teams down. She wants material that looks past code generation.

The Claude Academy course called the AI-native SDLC playbook addresses that wider question. SDLC stands for software development lifecycle. The playbook's conclusion is that models and harnesses have become more advanced, and that this progress lets an organization transform the entire lifecycle, not just the way it produces code. She can use the course to plan a change that spans her whole development process, treating quicker code production as one part of it.